A restaurant's phone ordering assistant used to require the model to call a `place_order` function on every turn. The owner's developer needs an equivalent on Claude Sonnet 5.6, which rejects forced tool use (`tool_choice` of type `any` or `tool`).

The migration has four parts. First, send `tool_choice: {"type": "auto"}`. Second, state in the prompt when `place_order` should be used. Third, turn on strict tool use by marking the tool `strict: true` and adding `additionalProperties: false` to every object in its schema, nested ones included. Strict tool use accepts only a subset of JSON Schema. Fourth, update that tool's schema keywords and the code that handles its responses.

One behavior differs from the old setup: with `auto`, Claude Sonnet 5.6 can reply without calling the tool at all. The ordering code has to handle a response that holds no call.